When the `datahub-search` or `datahub-lineage` skill in Claude's DataHub Skills plugin needs to query the DataHub catalog, it can delegate that query to an agent. The agent runs the search, browse or lineage operation, retrieves entity metadata, and hands back structured results. In the plugin's marketplace listing this agent is called `metadata-searcher`.